A city-guide publisher generates long, researched neighborhood reports and offers editors three quality tiers, assuming that each pricier Claude model gives a better report than the one below it.

Anthropic's research measurements don't support that ladder. On the 44 DeepResearch Bench II tasks scored for every model, at default effort on the Messages API, Claude Opus 5.5 scored 2.4 points above Claude Sonnet 5.5 for 1.5 times the cost per task. Claude Fable 5.2 cost 2.9 times as much as Opus 5.5 and scored 1.9 points lower. Against Sonnet 5.5, Fable 5.2 cost 4.3 times as much with no measurable gain in score. Before selling a top tier, the publisher should score each model on its own report briefs and measure what the extra spend buys on that workload.